The compaction request sent by the Anthropic Python SDK tool runner, scheduled with `runner.compact_before_next_turn()` under the `compact-2026-09-04` beta, omits several params because the API doesn't accept them together with `compaction`. The omitted ones are `context_management`, `stop_sequences`, a `tool_choice` that forces a tool (`any` or `tool`), and the output format, whether given as `output_format` or `output_config["format"]`, including the one in each of the `fallbacks`. The omission is limited to the compaction request, and the runner sends these params again afterwards.